**Q: First time submitting a plugin to Anthropic's directory. The portal says "This repository is private." and wants me to confirm something. What am I agreeing to?**

You're agreeing to the source upload. When a plugin sits in a private GitHub repository, the developer portal at claude.ai/directory/manage shows **This repository is private.** and asks you to confirm two things: that the repository's source is uploaded to Anthropic for automated scanning, and that it is visible to Anthropic reviewers. Without your agreement, the portal won't read the private repository. It also needs your connected GitHub account to have push access, and the Claude GitHub App to be installed on the repository and connected to your Claude organization.